**We set up the Slack × Claude Managed Agents app back when it was in claude-cookbooks. My understanding is that the claude-quickstarts version works the same and only some setup details differ. Is that right?**

Yes. The claude-cookbooks README says "The app behaves the same" after the move to `anthropics/claude-quickstarts`, and it lists three changes for people who set up the old version:

1. **Agent and environment:** they are defined in `agents/slack-assistant/*.yaml` and created with `./agents/setup.sh` and the `ant` CLI. `bun run setup` is gone.
2. **Anthropic webhook route:** it is `/managed-agents/webhook` rather than `/cma-webhook`, so update the endpoint URL in Claude Console → Manage → Webhooks.
3. **Configuration file:** the app reads `.env` rather than `.env.local`.